HubSpot is listed as "optional but high value" in the ad-manager skill of Anthropic's Small Business plugin. Claude pulls leads by source and deals closed by source from it, and the skill describes these as the truth check on what ad platforms claim. QuickBooks, Shopify and Square appear in the same list as optional connectors, used for the revenue actually collected in the period.